Whether a Python agent exits normally or dies on an error, calls that it answered as running through async tools on the Claude Messages API need a last word in the history. A completed call receives its actual output. A call cut off midway receives this:

```python
{
    "type": "tool_result",
    "tool_use_id": tool_use_id,
    "content": "api: This tool call was stopped before it finished. Its outcome is unknown.",
    "status": "failed",
}
```

Here "api" identifies the package whose tests were interrupted. Nothing goes to the API at shutdown, since these blocks matter only if the conversation is sent again later. Anthropic's loop records them in a `finally` block, which is also the place to save `messages`.